**Q: I assume Claude's Google Sheets plugin is read-only, so it can answer questions about a sheet but not change it. Correct?**

That is mistaken. With the Google Sheets plugin from the Claude marketplace, Claude can both read a spreadsheet and edit it. On the reading side, it can look up values and summarize and analyze your data. On the editing side, it can update cells, write formulas, and add rows, columns, and tabs. It can also build charts, filters, and formatting. A request to add a new tab, fill a column with a formula, and chart the result falls within the abilities that the plugin's listing names.